**Choosing an agent over a chat window for codebase work**

Reading through a codebase, making changes to it and then confirming that those changes worked goes beyond what a typical chat application does. Doing it takes a repeating loop of context gathering, action and verification, a context window that is actively managed, tools for executing work, and permissions the user can configure. Anthropic's product that puts all of these in the terminal is Claude Code.